`limit`, `page`, `order`, `next_page` and `prev_page` make up the pagination vocabulary of most Claude Managed Agents (beta) list endpoints. The first three travel in the query string: `limit` caps the items per page, `page` carries an opaque cursor from a previous response, and `order` picks `asc` or `desc` where sorting is supported. The last two come back in the response: `next_page` is the cursor for the following page, and `prev_page` is the cursor for the preceding one where backward pagination exists, which currently means only `GET /v1/sessions`.